Managing email infrastructure by describing tasks in natural language is the stated purpose of one connector in the Claude marketplace. Its listing says that a single integration is enough to give an AI agent native access to the whole email platform behind it, covering all aspects of a user's email setup. That platform is Resend, and the integration is the Resend connector, which takes the form of an MCP server.